**Why `.error` appears twice in batch error handling**

*Reviewing Python code for Claude's Message Batches API and I see `result.result.error.error.type`. Doubled names look like a typo. Is it?*

It's correct. When you iterate over batch results with the Python SDK, each item has a `result` attribute holding the outcome, and for an `errored` outcome the error type sits two `error` levels below that. An intermediate variable makes it easier to read:

```python
import anthropic

client = anthropic.Anthropic()

for result in client.messages.batches.results("msgbatch_01HkcTjaV5uDC8jWR4ZsDV8d"):
    outcome = result.result
    if outcome.type == "errored":
        if outcome.error.error.type == "invalid_request_error":
            print(f"Validation error {result.custom_id}")
        else:
            print(f"Server error {result.custom_id}")
```

The branch decides what you do next. A request with `invalid_request_error` needs its body fixed before you send it again. A server error can be retried directly.